# How to add a validated plan step to a PDF-filling Agent Skill

Suppose an Agent Skill (a folder of instructions and scripts that Claude uses for a task) has to update 50 form fields in a PDF from the values in a spreadsheet. If Claude applies edits directly, four things can go wrong: it may reference fields that don't exist, create values that conflict, skip required fields, or apply updates incorrectly. The plan-validate-execute pattern catches such mistakes early by placing a checked plan file between analysis and action.

Write the workflow into the Skill as five stages:

1. **Analyze** the form and the spreadsheet.
2. **Create a plan file.** Claude records the intended edits in a structured intermediate file, `changes.json`.
3. **Validate the plan.** A script checks `changes.json` before any change is applied.
4. **Execute** the validated changes.
5. **Verify** the result.

Supply the checking step as a script that you write and bundle. Validation is a deterministic operation, and for those a ready-made file such as `validate_form.py` is preferred over asking Claude to generate validation code. Running it through bash also keeps its full contents out of context, so only what it prints costs tokens.

Make that printed output detailed. A verbose, specific message helps Claude repair the plan:

```text
Field 'signature_date' not found. Available fields: customer_name, order_total, signature_date_signed
```

This message names the bad reference and lists the real field names, which lets Claude correct the entry in `changes.json`. The original PDF has not been touched at that point.